Summing millions of individual events to get a cost number is slow, and a data engineer at a seed and garden supply retailer has found that the events don't answer the IT director's question anyway. The director asks how much Claude the company uses and what it costs.

The question decides the API. Aggregated usage and cost figures come from Anthropic's two analytics APIs, the Claude Enterprise Analytics API and the Claude Code Analytics API, which are aimed at IT, FinOps, and platform teams. The Compliance API, which the engineer had been calling, returns per-event records for security, legal, and compliance teams. One such record might show that a specific user created a chat at a specific time.

She moves the director's report to an analytics API. It needs its own key, because the two API families are provisioned separately.